Input and output types for Claude Sonnet 5.6 (`claude-sonnet-5-6`) are listed as "Text and images → text." A request may contain written text, images, or both together, and the response is always text. Visual understanding is one of the model's typical uses, so it can read a picture and discuss it, but it does not return images.